**Status `idle` as the checkpoint when stopping an agent**

Seeing the status `idle` is the middle step of bringing a running agent session to a halt. Before it comes the interruption: the caller sends `user.interrupt` and then holds back from sending any `user.message` event. After it comes the cleanup, in which a session that nobody needs any longer gets archived or deleted. These three steps, in that order, are how a running session is stopped in Claude Managed Agents on Claude Models on Google Cloud (Anthropic managed), Anthropic's Claude API offered through Google Cloud projects.